**Q: What format does the draft from Claude's clinical trial protocol skill follow? I'd rather not get a loose outline that I have to restructure by hand.**

The Clinical Trial Protocol Draft Generation demo skill for Claude follows the formal FDA/NIH template for IND and IDE protocols. What it writes is an initial full protocol in that template, so you get more than an outline, though it is still a first draft. The skill builds the draft for a phase 2 or phase 3 trial from the initial documentation you supply about a new medical device or investigational drug. As a sample skill, it can be edited to fit your own workflow before you upload it.